Follow-up prompts in a Claude conversation let a user improve a spreadsheet dashboard after seeing the first version, with no need to start from scratch. The user can request calculations, additional tabs or new features. For an invoice dashboard, one such request is: "Can you add a column showing how many days it's been since each invoice? I want to see which pending payments are getting old."